`os.WriteFile(filepath.Join(outDir, f.ID), data, 0o644)` stores a downloaded Claude Managed Agents (beta) session file under its file ID. Here `f` is a file listed by the Anthropic Go SDK, `data` is its content, and `outDir` is a directory such as `session_files/<session ID>`. `f.Filename` stays out of the path because the agent or the uploader chose it. It appears only in a printed line beside the ID.

```go
outDir := filepath.Join("session_files", session.ID)
if err := os.MkdirAll(outDir, 0o755); err != nil {
    panic(err)
}
if err := os.WriteFile(filepath.Join(outDir, f.ID), data, 0o644); err != nil {
    panic(err)
}
fmt.Printf("%s %q\n", f.ID, f.Filename)
```